**New to AI-generated UI. I gave Claude Sonnet 5 loose briefs for a clinic scheduling screen and an internal log viewer, and both came back with the same look. Did I break something?**

Nothing is broken. When a frontend or design brief is open-ended, Claude Sonnet 5 might settle into one consistent visual style, a kind of house style, and reuse it across unrelated projects.

That default is not always wrong, and for some briefs it reads well. It can be a poor fit for dashboards, developer tools, fintech, healthcare, and enterprise apps, and your two screens fall under healthcare and developer tools.

To move Claude Sonnet 5 off the default, either spell out a concrete alternative design or ask it to propose several visual directions before it starts building.